**`toggleMcpServer()` saves the choice for the project**

`toggleMcpServer()`, a method on the TypeScript Agent SDK's `Query` object, disconnects an MCP server and removes its tools from the session when you disable it. If the server uses stdio, SSE, or HTTP, Claude Code also saves your choice for the project. For a server of those types that was added mid-session with `setMcpServers()`, the removal of its tools requires Claude Code v2.1.285 or later.